Concurrency is a latency lever at three levels of a Claude API application, and every level has a limit.

- **Tool calls:** independent read-only calls can run together. Near-instant tools are a case to skip, and tools with side effects or a required order need care.
- **Subagents:** independent subtasks can run side by side. Each subagent reads its own context, which can raise cost, and requests sent together don't share a cache.
- **Tasks of a job:** independent tasks can run at once, until rate limits become the bound.